**When the end of a long log goes missing**

Yusuf's mobile app build prints thousands of lines, and the real error usually sits deep inside them. Claude Code used to see only part of that output, so he got into the habit of redirecting every build into a text file and asking Claude to open it.

Claude Code took over that chore in version 2.1.2 (January 9, 2026). The release changed large bash command outputs to be saved to disk instead of truncated, which allowed Claude to read the full content. It made the same change for large tool outputs in general: they were persisted to disk, with full access provided through file references, which point to the saved file.

On 2.1.2 or later, Yusuf can ask Claude to run the build directly and find the error, without his manual redirect. `claude --version` tells him which version he has.